An IT administrator receives a request from the finance team, who want Claude to answer questions about which company datasets are certified and who owns them. Before he approves anything, he needs to know what must already be in place.

The plugin that matches the request is Informatica, listed in the Claude marketplace, and it has two requirements. The first is an Informatica IDMC tenant, where IDMC stands for Intelligent Data Management Cloud. The second is the Informatica Catalog Discovery connector.

The plugin's work is governed catalog discovery: it finds tables, columns, files, glossary terms and policies across the enterprise catalog and grounds its guidance in catalog metadata. The administrator therefore checks that the company has the tenant and the connector, since the Informatica plugin requires both.